**Adding personal Claude data to an Enterprise workspace already in use**

Data that can move from a personal Claude account is added to the organization's workspace when the user already has a Claude Enterprise account and the company has claimed its email domain. Items such as custom skills, Claude Docs, Cowork tasks in the cloud, and connected apps are left behind, and the transfer can't be reversed. A list of what will and won't move appears before the user confirms. This outcome comes from choosing "Bring what you can," which is unavailable under HIPAA readiness or customer-managed encryption keys (CMEK).